# Design note: where `permissionDecision` applies in Claude Code hooks

A Claude Code hook is a command that runs at a lifecycle event and can answer with JSON on stdout. Two events discussed here use a field named `permissionDecision`: `PreToolUse`, which fires before a tool call executes, and `PreModelSwitch`, which fires before Claude Code applies a model switch that you or a client requested.

For model switches, `"allow"` lets the switch go ahead and `"deny"` cancels it. The value that needs care is `"ask"`, because its effect depends on the event and the setting:

- From a `PreToolUse` hook, `"ask"` escalates the tool call to the user by showing the normal permission prompt.
- From a `PreModelSwitch` hook, `"ask"` has you confirm the switch when you run `/model` in an interactive session. In every other situation, Claude Code takes `"ask"` as a refusal.

A `PreModelSwitch` hook that returns `"ask"` for a switch requested outside interactive `/model` therefore stops that switch.

`PreToolUse` also accepts `"defer"` in non-interactive mode, started with the `-p` flag. Deferring ends the turn while keeping the tool call preserved, so that an Agent SDK wrapper can collect input and resume afterwards.

The field doesn't carry over to all events. `PreToolUse` places it at `hookSpecificOutput.permissionDecision`, but `PermissionRequest` hooks state their decision in `hookSpecificOutput.decision.behavior`, and `PostToolUse` and `Stop` hooks use `decision: "block"` at the top level of the JSON. Hooks declared with `type: "prompt"` handle their output differently from these.